**Fetching a Zoom recording resource directly**

After a Zoom MCP recording call hands back a resource URL, the direct request to that URL should carry the same bearer token that was used before. The MCP error reference of the Zoom plugin in anthropics/knowledge-work-plugins names an omitted token on this follow-up fetch as the likely reason for one symptom: the returned resource URL answers with status `401`.